An online ticket seller lets Claude help with database schema changes. The backend developer's draft instruction says only "migrate the database carefully," which leaves the command and its options open on an operation that breaks easily.

This job needs low-freedom instructions in the Agent Skill: a specific script with few or no parameters. Low freedom fits when operations are fragile and error-prone, when consistency is critical, or when a specific sequence must be followed. The Skill's instruction file, `SKILL.md`, should state the exact command:

````markdown
## Database migration

Run exactly this script:

```bash
python scripts/migrate.py --verify --backup
```

Do not modify the command or add additional flags.
````

Imagine Claude as a robot on a narrow bridge with cliffs on both sides, where only one way forward is safe. Migrations that must run in exact sequence call for specific guardrails and exact instructions.